**Finding out when a stored login will expire in the TypeScript Agent SDK**

An app that runs on a stored claude.ai login or an Enterprise Admin Console sign-in can learn the expected end date from its result messages. The value is the earlier of the two ends, written as an ISO 8601 timestamp, and the login may stop as much as three days ahead of it. No value appears when the date is unknown or when a different credential is in use. Support starts at Agent SDK v0.3.318, or v0.3.347 for Admin Console sign-ins. The field is `credential_expires_at` on `SDKResultMessage`.